If Claude Code asks for permission too often on your own machine and you are not using auto mode (where a classifier replaces the prompt), the place to begin is the sandboxed Bash tool in auto-allow mode, chosen by running `/sandbox`. Don't rely on this tool alone for fully unattended work: only shell commands are constrained by it, which falls short both for `--dangerously-skip-permissions` sessions and for auto mode. On Windows, the tool needs WSL2.